**Worked example: a running-club log built as a Claude artifact**

Priya is on a Claude Team plan and wants a small tool where colleagues record their runs. She asks Claude for an artifact, an interactive tool that opens beside the chat. Because artifacts can store data between sessions, entries are still there the next week. This storage is offered on Pro, Max, Ultra, Team, and Enterprise plans, not Free, on Claude on the web and Claude Desktop.

*Choosing storage types.* As the builder, Priya decides where each kind of data goes. She puts training notes in personal storage, where each person keeps private data. The mileage leaderboard goes in shared storage, where everyone sees and works with the same numbers.

*What a colleague sees.* Since the tool uses shared storage, Marco gets a confirmation from Claude on his first use, explaining that his data will be visible to others using the artifact. He didn't make the storage decisions, so he should check what is shared before typing anything sensitive.

*Sizing the data.* The default ceiling is 100 MB of data and 25,000 documents, meaning saved records, and whichever is reached first applies. If each run is one short record, the record count is the number to watch: 50 runners at 500 records each would reach 25,000.

*Adding race photos.* Priya includes an upload control, which accepts files such as images, PDFs, or spreadsheets saved as CSV. She can upload as the owner, and so can people in her organization who can edit the artifact. A file can be up to 20 MB, or 2 MB for an SVG image, and the artifact holds at most 5000 files and 1 GB in total.